A hobbyist building a photo gallery site finds a snippet on a forum that promises to clear temporary files automatically after each edit Claude Code makes. He is about to paste it into his settings without reading it closely.

The snippet is a command hook, a shell command that Claude Code runs automatically at a chosen point in its lifecycle. Command hooks are the right tool for this kind of cleanup, but they execute with his full user permissions. They can modify, delete, or access any file that his user account can access, which includes folders far from the gallery project.

Before adding it to his configuration, he should review each command line by line and test it. For a deletion script, that means confirming exactly which paths it touches, checking that variables are quoted as `"$VAR"`, and rejecting file paths that contain `..`.